**A reading tour of the computer-use-best-practices code**

"Computer and Browser Use with Claude" is a macOS demo in the computer-use-best-practices folder of Anthropic's anthropics/claude-quickstarts repository. A reader should keep the companion computer-use best-practices guide open as well, since the two are intended for side-by-side reading. It is published at claude.com/blog/best-practices-for-computer-and-browser-use-with-claude.

**First stop: `computer_use/tools/`.** This directory answers the question of what the model is told about its tools. Each computer-use and browser-use tool that the model sees is defined explicitly there, so the name, the description and the JSON schema can be read exactly as they enter the API call.

**Second stop: `computer_use/image.py`.** This file handles screenshot sizing. It is a port of the API's reference resize. The purpose is that the model sees exactly the pixels that the code sends, which keeps click coordinates accurate.

**Third stop: the batch tools.** `computer_batch` and `browser_batch` allow the model to chain predictable actions within a single turn. The README states the benefit with a condition: batching can meaningfully reduce latency and cost on workloads where the model can confidently plan several steps ahead. The demo encourages the habit with `BATCH_REMINDER`, a reminder that is appended after the model makes a lone single-action call.